The Legal Productivity Plugin, Anthropic's plugin for in-house legal teams, carries a disclaimer in its README: "This plugin assists with legal workflows but does not provide legal advice." The disclaimer tells users always to verify conclusions with qualified legal professionals. It adds that AI-generated analysis should be reviewed by licensed attorneys before anyone relies on it for legal decisions.